Passage plans from a sailing school's route assistant need more careful reasoning, and the developer is hunting for the dial. The agent definition on Claude Managed Agents has `"model": "claude-opus-5-6"` as a plain string, and none of the top-level fields (`name`, `system`, `tools`, `skills`) looks like the right home for it.

The setting is `effort`, and it lives inside `model`. That field accepts either a bare model ID or an object, and only the object form has room for an effort level:

```json
{
  "name": "Passage planner",
  "model": {"id": "claude-opus-5-6", "effort": "high"}
}
```

The level names are `low`, `medium`, `high`, `xhigh` and `max`. Send the body to `POST /v1/agents` to create the agent.

One caution for later: a session that overrides `model` replaces the whole object, so the saved `effort` doesn't follow it and has to be set again in the override.